**Where to read about retention, delete and purge for merchant memory**

Someone building on the anthropics/commerce-agents reference merchant agent may want to know how memory writes are filtered, how retention works, how delete and purge behave, or what `enable_memory` governs. The commerce-merchant-operations skill does not spell these out; it calls them the shared rules and names another skill as the place to look. That skill is commerce-trust-safety.